A process inside the company network that reaches the proxy of a Claude Enterprise MCP tunnel can reach the MCP servers too, since the proxy doesn't authenticate its caller. Limiting network access to the proxy and the MCP servers is therefore assigned to the organization. Two other duties sit with Anthropic under the shared responsibility model: making sure Claude's requests go only to tunnels the organization owns, and restricting access to the tunnel so that Anthropic is the only sender of requests.